**Claude knows results only come in `tool_result` blocks, so chat text can't confuse it, correct?**

*My app relays partner messages into the conversation while async calls on the Claude API are still running.*

Not correct. While a call is running, Claude sometimes treats outside text in a `user` message as that call's result, even though you send results only in `tool_result` blocks. Messages your application relays and logs a user pastes both reach Claude this way.

For the partner messages, have your code state where the text came from, and don't send it as a `user` message on its own. Also, don't depend on how Claude reads such text to hold back a risky step. A deploy, refund or payment should be refused by your code until your records show its approval or check passed.